`quickdesign spy add` can take a Facebook page URL, but it then depends on an extra step. QuickDesign's BFF, the backend the CLI calls, runs a Playwright probe against Meta's Ad Library to turn the slug (the page's URL handle) into a numeric page ID. The QuickDesign skill puts the failure rate of this probe at about 10-20% of slugs. Causes it names include a renamed page, a geo-restricted page, and a brand that uses a non-obvious URL handle.